**Questions and answers on scoping work for Claude Code**

*How can a developer judge whether a prompt is clear enough?*
Anthropic's guide on scaling agentic coding advises treating Claude like an engineer. The test is whether a teammate would understand exactly what is being asked from the prompt alone. If not, the developer should predict the teammate's follow-up questions and provide those details to Claude proactively. The guide also notes that the right structure, contents and order are critical for optimal results, as with any AI agent.

*How big should each request be?*
Each command should have a single, clear objective. For an e-commerce system, the guide sequences the prompts as database schema, then product catalog API, then shopping cart functionality.

*How small do steps get under test-driven development?*
Under this approach, where tests are written before the implementation, the guide recommends small, testable chunks, with Claude Code implementing just enough code to make one test pass at a time. Its authentication example moves from basic login validation to password hashing to session management.

*Is it better to list every requirement at the start?*
The guide says no. Incremental refinement, such as a simple user login form, then input validation, then password strength requirements, builds better results than trying to specify everything upfront.

*What gives Claude Code a concrete target when something breaks?*
Clear acceptance criteria that state expected versus actual behavior do this. The guide's example is "Expected: API returns 200 status with user data. Actual: Returns 401 with 'invalid token' message." The developer should also share the code files, configuration files or data related to the issue, because Claude Code can't debug code it can't see.